The runbook at a bike-share operator ends with a reassuring line: "If the maintenance-scheduling agents misbehave, downgrade the cluster and reinstall the old version." Its self-hosted Claude Managed Agents deployment sits on a Google Kubernetes Engine (GKE) 1.35 cluster.

That line stops being true once the sandbox migration begins. Moving sandboxes from the Agent Sandbox add-on's `v1alpha1` API to `v1beta1` starts by upgrading the cluster to 1.36.3-gke.1767000 or a later 1.36 version, where GKE serves both APIs. GKE can't return to 1.35 afterward, and rolling self-hosted Claude Managed Agents back to release 0.16.0 or earlier needs 1.35.

The operator should treat the cluster upgrade as the point of no return. While it's still deciding, a `no_minor_upgrades` maintenance exclusion holds automatic upgrades on 1.35, and the move has to finish before that exclusion ends.